**Q: What switches off "Skip all approvals" in Claude Desktop on 3P, and how do I end it in tasks that are already open?**

"Skip all approvals" is the mode, allowed by the `skipApprovalsEnabled` key of Claude Desktop on 3P (third-party mode), in which Claude works in tasks without asking for approval. Two other settings turn it off: the `disableBypassPermissionsMode` key, and a ban on bypass mode in Claude Code's managed settings. If you enabled `skipApprovalsEnabled` and the mode is not available, check those two.

To end the mode in tasks that are already open, write `skipApprovalsEnabled` with the value `false`. The key is off by default, and Code sessions do not use it.